System prompts, skills, and agent files are the three places where standing delegation instructions can live. These are persistent lines telling the model to pass work to subagents, the helper agents it starts through a tool. Before switching an application to Claude Fable 5.2, open and read each of those files. Removal is conditional: if testing shows that Claude Fable 5.2 delegates more than the tasks call for, delete the delegation lines that no longer serve a purpose.